**Decoded my Entra ID token and there's no `groups` claim at all**

*Hi! I'm in loads of groups, so this surprised me. Our self-hosted Claude Managed Agents server gives me no role. Must we abandon groups?*

Your many memberships are the cause. Microsoft Entra ID drops the `groups` claim for a person who belongs to many groups, which leaves the server nothing to match against the issuer's `roles` entries.

You can keep using groups: configure Entra ID to emit only the groups assigned to the application. The other fix is to assign app roles to people in Entra ID and add this to the issuer entry, so the server reads app roles instead of groups:

```yaml
groups_claim: roles
```